A developer who has an Amazon Bedrock bearer token rather than AWS credentials can pass it in code when creating a Claude client for the `bedrock-runtime` endpoint. Anthropic's Python and TypeScript Bedrock clients both take the token in the API key slot. In TypeScript, with the `@anthropic-ai/bedrock-sdk` package, the option is `apiKey`:

```typescript
import AnthropicBedrock from "@anthropic-ai/bedrock-sdk";

const client = new AnthropicBedrock({ apiKey: "your-bearer-token", awsRegion: "us-west-2" });
```

The Python equivalent, from the `anthropic` package, is spelled `api_key`:

```python
from anthropic import AnthropicBedrock

client = AnthropicBedrock(api_key="your-bearer-token", aws_region="us-west-2")
```